A logistics company's Java service lets Claude reschedule freight pickups. The developer wants to look at each proposed change and refuse some before any rescheduling code executes. The service already uses the tool runner in the Claude API's Java SDK, a beta helper that calls the API, runs the tool functions and returns their results to Claude in a loop.

Each iteration yields the assistant message before the tools run, which leaves room for a take-over: the developer inspects the tool call, then supplies the assistant message and a `tool_result` for every call. In Java the method for this is `runner.setNextParams(...)`, and it does stop the tool function from running. The number of turns should be limited.

This differs by language: in Python and C# the function still runs after a take-over. A manual loop remains the recommended design for human approval.